**Trigger phrases for the Zoom plugin's webhook skill?**

The `setup-zoom-webhooks` skill in the Zoom plugin (anthropics/knowledge-work-plugins) declares five of them in the `triggers` list of its frontmatter, the YAML block at the top of its `SKILL.md`:

```yaml
triggers:
  - "zoom webhook"
  - "webhook signature"
  - "x-zm-signature"
  - "event subscription"
  - "recording completed webhook"
```

Two name the topic broadly: "zoom webhook" and "event subscription". Another two concern verification: "webhook signature" and "x-zm-signature", the header in which a Zoom webhook request carries its signature. The last, "recording completed webhook", matches the `recording.completed` event, which signals that a cloud recording is ready.